`claude_project_viewed`, like `claude_file_viewed`, `claude_chat_viewed` and the other `claude_*_viewed` types in the Claude Compliance API Activity Feed, means that a Claude app loaded content from Anthropic's servers. It does not mean a person looked at it. Every load is recorded, with no deduplication. The web, desktop and mobile apps load at different moments, sometimes in the background, and can show a cached copy with no load at all. Counts therefore vary by platform and match neither messages sent nor screens viewed.